**Our product has a single-reply chat feature and a multi-step repo auditor. Which one should get a Claude task budget?**

The auditor is the better fit. Task budgets (Claude API beta, header `task-budgets-2026-03-13`) work best in agentic workflows where a supported model such as `claude-opus-5-6` makes multiple tool calls and decisions before finalizing its output and awaiting the next human response.

Reach for one in any of three situations. You want the model to self-regulate its token spend on long-horizon tasks. You have a predictable per-task cost or latency ceiling to enforce. Or you want a graceful finish near the budget, such as a summary of findings or a progress report, rather than a cutoff mid-action. A repo audit with many tool calls can match all three.